**Spotting an unfinished sign-in**

Seeing **Connect** or **Reconnect** on a connector in Claude tells a developer that the sign-in was never completed. This connection check follows the step of adding an MCP server by URL as a custom connector: confirm that the connector is listed, then look for either label. Both things are visible at https://claude.ai/customize/connectors/yours, the list of your connectors.